**Telling a pixel position from an element**

Your click handler for the Claude API's browser use tool (`browser_toolset_20260801`) may be handed either a pixel position in the viewport or an element reference from `read_page` or `find`. The `type` field of the `target` object says which one arrived, as this Python stub shows:

```python
def click(target):
    if target["type"] == "ref":
        return f"clicked {target['ref']}"
    return f"clicked at ({target['x']}, {target['y']})"
```

The `"ref"` form is called a `RefTarget`. The `"coordinate"` form, whose `x` and `y` are integers, is called a `CoordinateTarget`.